**What Claude Duet is**

Claude Duet is a research preview of Claude that you message the way you'd message a person. You type a message or record a voice message, and Claude Duet works in the apps you've connected and lets you know when something needs you. It is designed to ask before four kinds of action: sending a message, making a payment, signing a document, or deleting anything. During the preview it is available by invitation to people on Pro, Max, and Ultra plans in the US, India, Indonesia, Brazil, and Japan.

The product runs on your existing Claude account. Your account settings apply to it, and its work counts against your plan's usage limits. Any memory, skills, and connectors (links between Claude and apps such as Gmail or Slack) that you've set up in Claude are available from the first message you send.

The work itself happens on a computer in the cloud that belongs to Claude Duet, so a job can continue after you close the app. When a request involves a website that has no connector, Claude Duet uses its own browser, which also runs in the cloud.

Conversation centers on one main thread that stays in one place, so Claude Duet picks up where you left off. You can also start separate channels for different topics, for example one for hiring and another for invoices. The channels share the same memory, so splitting subjects across them keeps the conversations apart without giving each one a separate memory.